Eligible for zero data retention (ZDR), not eligible for HIPAA: that pair of statuses describes the Claude Platform feature that sends request spans to your observability platform, OpenTelemetry API tracing. Each status has a qualifier. Covered Models are subject to restrictions on the ZDR side, and exporting metadata is still possible for a HIPAA organization. After a span reaches its destination, it sits outside Anthropic with the provider you selected, which applies its own rules for retention and access.